A logistics planner lets one model draft delivery routes while a second model gives it guidance. The developer switched the drafting model from Claude Opus 5 to Claude Fable 5.2, left Claude Fable 5.1 as the guide, and now gets a 400 error.

This setup is the advisor tool, which is in beta on Claude Platform. The model doing the work is the executor, and the model it consults is the advisor. A Claude Opus 5 executor can pair with several advisors, including Claude Opus 5 and Claude Fable 5.1. A Claude Fable 5.2 executor is narrower: only Claude Fable 5.2 or Claude Mythos 5.2 may advise it, and every other choice returns a 400 error.

The fix is to change the advisor's `model` to `claude-fable-5-2` or `claude-mythos-5-2` together with the executor's.